Context editing on the Claude API clears older conversation content on the server, and it restarts the prompt cache only at the moments when a clear happens. Server-side compaction follows the same pattern with summaries: the cache restarts only when it summarizes. Both differ from trimming history in client code on each turn, which restarts the cache every turn. With context editing, clear enough at once to make each restart worthwhile, and check recall on an eval.